"Copy to project," the Dispatch export option on Pro, Max, and Ultra plans, carries memory from the retired Claude Cowork beta into a private project called "Claude Dispatch." The user's preferences, ongoing work, and the notes Claude kept are copied to two places: the project's memory and the project's Library. Size creates one exception. A note over 100 KB goes to the Library only and is not added to the project's memory.